# Questions and Answers About the Hardware Buddy Window

The Hardware Buddy window in Claude for macOS and Windows is where a user pairs a maker device over Bluetooth LE and sends it files.

**Is the feature available by default?**
No. The BLE API works only when the desktop app is in developer mode, which is switched on with **Help → Troubleshooting → Enable Developer Mode**. It is meant for makers and developers, and it isn't an officially supported product feature.

**What can be dropped on the window?**
The drop target takes a folder and streams its flat contents to the device. The kind of content doesn't matter to the transport, so GIFs, config blobs and firmware images all qualify. The limit is on size: the total must be under 1.8MB.

**Why does the device receive a name that differs from the folder's?**
The push opens with a command such as `{"cmd":"char_begin","name":"bufo","total":184320}`. Its `name` is normally the folder's name. A `manifest.json` in the folder that has a `"name"` field takes precedence.

**Why might a push fail after a few seconds?**
One cause is a device that doesn't want pushed files. Such a device declines by not acking `char_begin`, and the desktop times out after a few seconds and reports the failure to the user.

**What does clicking Forget do?**
It makes the desktop send `{"cmd":"unpair"}`. The device is expected to erase its stored bonds and to ack like any other command, with `{"ack":"unpair","ok":true}`. The next pairing then shows a fresh passkey.